**Q: Is the EFS setup on Google Cloud something I can just start, or are there configurations where I should check with Anthropic beforehand?**

Three situations call for a conversation with your Anthropic account team before you proceed with Enterprise Frontier Safeguards (EFS, beta) on Claude models on Google Cloud (Google managed):

1. You use domain-restricted sharing or VPC Service Controls.
2. The Google Cloud project you plan to link is used by another of your Anthropic organizations.
3. You want a regional endpoint. The regions EFS lists cover the US multi-region (`us`), EU multi-region (`eu`) and Global (`global`) endpoints.

Even when none of these applies, you'll still contact the account team after linking your projects, because they approve your organization as an EFS platform.